The `ca.crt` to fingerprint, on a Claude Enterprise MCP tunnel install that uses your own server certificate, is the one belonging to the certificate authority (CA) that signed the install's deployed `tls.crt`. That CA might not be your newest. On release 3.0.0 or later, run this from the directory holding that `ca.crt`:

```bash
openssl x509 -in ca.crt -noout -fingerprint -sha256 | cut -d= -f2 | tr -d : | tr A-F a-f
```